**A friend at another company wants the Claude plugin I made, and my brother on a personal plan does too. Can I just add them with Share?**

**Share** is the wrong tool for both of them, because it reaches only members of your own Team or Enterprise organization. Send each of them the plugin as a file: either the `.plugin` file or a zip of the plugin. They bring it into Claude with **Add > Upload plugin**. What they end up with is a separate plugin on their own account, not a share of yours.